Up to 4096 characters of text can tell an agent how it should use a particular memory store attached to its deployment. That text is set for each attachment and ends up in the system prompt, rendered into its memory section. A deployment here means a configured instance of an agent in Claude Managed Agents. The Anthropic Terraform provider exposes the text through the `anthropic_beta_deployment` data source as the read-only attribute `resources.memory_store.instructions`.